**Plugin marketplace in Claude Desktop on 3P**

A plugin marketplace is how an administrator distributes plugins and skills to users of Claude Desktop on third-party (3P). The marketplace can be hosted in git or served over HTTPS. It is not the only route: an organization that has neither a git server nor a file host can skip the marketplace and deploy plugins from a directory on each device instead.